**Keeping the API and needed hosts reachable under restricted egress**

Once outbound traffic is limited to named hosts, a Claude Managed Agents (beta) sandbox can't connect to a host that isn't named. So every host your agents' commands need has to be added, and `api.anthropic.com` has to remain unless the sandboxes reach the Claude API by way of a proxy. In the `cma-sandboxes` Helm chart for Kubernetes, these names belong in `egress.fqdnGke.hosts`, which the `fqdnGke` egress mode uses on Google Kubernetes Engine (GKE) clusters with Dataplane V2.